**Some of my messages use plain strings for content and others use lists. I figured that doesn't matter for prompt caching as long as the words are the same. Right?**

Don't count on that. Prompt caching on the Claude API requires the message prefix structure to be identical from one request to the next, so the shape of the messages matters, not only their wording. The Claude Cookbook's "Session memory compaction" recipe (January 2026) handles this in Python by converting every message's content to list format, a list of text blocks, so the structure stays consistent:

```python
{"role": msg["role"], "content": [{"type": "text", "text": text}]}
```

Apply the same normalization to all messages on every request.